`str_replace` failures fall into three cases in the Claude API memory tool, where your application edits Claude's stored files on request. The command replaces the text given in `old_str`. Its recommended error strings appear below in this order: the file is missing, the text has no verbatim match, and the text matches more than once. The third string lists the line numbers of the duplicates.

```text
Error: The path {path} does not exist. Please provide a valid path.
No replacement was performed, old_str `{old_str}` did not appear verbatim in {path}.
No replacement was performed. Multiple occurrences of old_str `{old_str}` in lines: {line_numbers}. Please ensure it is unique
```